The contractor whose GitHub token an agent was using has finished his engagement with a ski-resort lift-status app. A staff engineer has her own token ready and wants the running agent to keep going with it rather than start over.

In Claude Managed Agents, a beta feature behind the `managed-agents-2026-04-01` header, a mounted repository's token can be rotated on a live session. The Python SDK method is `client.beta.sessions.resources.update`. Argument order matters: the repository resource's ID goes first as the positional argument, while the session's ID travels in the `session_id` keyword.

```python
listed = client.beta.sessions.resources.list(session.id)
repo_resource_id = listed.data[0].id

client.beta.sessions.resources.update(
    repo_resource_id,
    session_id=session.id,
    authorization_token="ghp_your_new_github_token",
)
```

Her replacement should be a fine-grained personal access token with the minimum permissions required. The call changes only the credential; mounting a different repository still takes a new session.